An engineer on a museum's virtual tour team has finished captions in one place and still-changing captions in another. The curator asks for a single list that reads in the order people spoke.

In the anthropics/knowledge-work-plugins repository, the Zoom plugin's React `LiveTranscription` example for the Zoom Video SDK for Web builds that list at display time. Final captions sit in the `transcriptions` state array, and interim ones (not yet finished) sit in a Map called `interimMap`. The component spreads both into one array and sorts it by timestamp, earliest first:

```typescript
const allTranscriptions = [
  ...transcriptions,
  ...Array.from(interimMap.values()),
].sort((a, b) => a.timestamp - b.timestamp);
```

`Array.from(interimMap.values())` turns the Map's entries into an array. The sort uses each entry's numeric `timestamp`, which comes from the `caption-message` payload as a Unix timestamp. The component then maps over `allTranscriptions` to render the rows.